# Request errors with customer-managed encryption keys

A Claude Platform workspace protected by a customer-managed encryption key (CMEK) depends on a key held in your own key management service: AWS KMS, Google Cloud KMS or Azure Key Vault. When Anthropic can't use that key after setup, requests fail, and the error code points to the kind of problem.

**`cmek_key_disabled` (400).** The message reads "Customer-managed encryption key is disabled or revoked. Re-enable the key to restore access." Your key management service received Anthropic's call and refused it. Work through the causes in this order:

1. The key is disabled.
2. Anthropic's access to the key was removed.
3. On AWS KMS, the key policy lists workspaces but leaves out this one.
4. On AWS KMS, an IP condition blocks Anthropic's outbound IP addresses.

**`cmek_key_network_blocked` (400).** Network access controls on the key management service, such as a KMS firewall or an IP allowlist, stopped the request. The key itself might be healthy. Allow Anthropic's published IP addresses in the service's network rules, and contact Anthropic support if the configuration already looks correct.

**`cmek_key_unreachable` (503).** Anthropic couldn't reach the workspace's key. Retry the request. If the error continues, check that the key is available in your key management service, or contact Anthropic support.

The two 400 errors call for a look at the key's state, access and network rules, while the first response to the 503 is a retry.

A different symptom is a feature that stopped working. CMEK turns off some features, so the feature might be one of them. Claude Platform and Claude Enterprise each have their own list of those features, so check the one for your product.